**I'm building an "edit session" form for our Claude Managed Agents dashboard. Which fields should be editable and which should be locked?**

Base the form on what UpdateSession (`POST /v1/sessions/{session_id}`, beta header `managed-agents-2026-04-01`) accepts:

- `title` and `metadata` can be editable.
- `agent.tools` and `agent.mcp_servers` should be enabled only while the session is `idle`. Changes to them apply to that one session.
- `budget`, the spending cap, is editable only where one already exists. A new cap must exceed the list cost consumed so far, `null` removes it permanently, and a budget can't be added after creation.
- `vault_ids` must be locked. It can be set only when the session is created, and an update that includes it is rejected, so leave it out of the request body.